For a monthly adoption slide, an operations analyst named Dana pulls thirty-one daily reports and adds up how many people used the GitHub integration. Her total exceeds the company's headcount, since anyone who worked on several days was counted several times.

Dana should ask the beta Get Connector Usage endpoint for the range directly. With `date`, the `distinct_user_count` field is the number of distinct users who used the connector on that one day. With `starting_date` and `ending_date`, it is recomputed as an exact distinct count over the window and is never a sum of per-day values.

```bash
curl "https://api.anthropic.com/v1/organizations/analytics/connectors?starting_date=2026-08-01&ending_date=2026-09-01" \
    -H "Authorization: Bearer $ANTHROPIC_API_KEY"
```

The start is inclusive and the end exclusive, so this request covers all of August. A request takes either `date` or `starting_date`, not both. Access requires a Claude Enterprise plan and a key with the `read:analytics` scope.